"Deploying Claude across your organization," Anthropic's guide covering Claude Cowork adoption, opens its chapter on adoption at scale with a claim about where the difficulty lies: "Deploying the technology is the easy part; getting an organization to actually use it is much harder." The chapter then presents a rollout framework for Claude Cowork in three phases, Evaluate, Pilot and Scale, spread across six months.